**`thread.parent_thread_id` as a filter (Python SDK)**

`thread.parent_thread_id` reveals a thread's role in a multiagent Claude Managed Agents session (beta). The primary thread has null there, seen as `None` in Python, and every child thread has a non-null value. Testing it against `None` while iterating the thread list yields a child:

```python
child_thread = next(
    thread
    for thread in client.beta.sessions.threads.list(session.id)
    if thread.parent_thread_id is not None
)
```

`next` returns the first listed thread that passes the test.